Customers of an online furniture shop ask where their sofa and their lamp are. Claude calls the same parcel tracking tool twice in one response, and the developer's Python code stores answers in a dictionary keyed by tool name, so the second answer overwrites the first.

The Claude API identifies calls individually. Each `tool_use` block, which is Claude's request to run a tool, has its own `id`. The `tool_result` block sent back is linked to the call it answers through `tool_use_id`, which holds that `id`.

```python
tool_results = []
for tool_use in tool_uses:
    result = track_parcel(tool_use.input)  # the shop's own function
    tool_results.append(
        {"type": "tool_result", "tool_use_id": tool_use.id, "content": result}
    )
```

Both results then travel together in the next user message, each attached to the correct parcel request.